**Q: Our company is pretty cautious about sending threatening letters. Does the claude-for-legal IP Counsel Plugin take that into account, or does it treat every client the same?**

It takes it into account through a setting called enforcement posture. During setup, the plugin (`ip-legal`) asks where you land on the aggressive / measured / conservative spectrum for sending assertion letters. It also asks who approves sending each type of letter. Your posture then flips the defaults of three skills: cease-and-desist, takedown and infringement-triage. A cautious company like yours might answer conservative, and those three skills would then start from the defaults for that posture rather than from the ones an aggressive practice would get.